Chat, email, cloud storage, wikis, project management, CRM and ticketing can all be searched at the same time with one query. That is what the Claude marketplace listing describes for Enterprise Search, a plugin that handles a company's separate tools as if they formed a single searchable knowledge base. The listing states the result as "no more switching between apps to find the answer."